Deployment scope is the choice that decides who receives Claude for Outlook when an administrator deploys it from a manifest file in the Microsoft 365 Admin Center. There are four options: the entire organization, specific people, specific groups, or just the administrator for testing. With a scope chosen, the administrator reviews the settings and selects Finish deployment. One step remains afterwards, which is completing Microsoft Graph admin consent.